The files Ingrid needs for one manufacturing prospect are scattered: call notes on her desktop, the company's annual filing in Downloads, an account plan somewhere else. The last summary she wrote has gone missing altogether. She is a freelance business development consultant and has no assistant to sort it out.

A working folder in Claude Cowork solves both problems. Ingrid drags the files she will use into one folder on her machine, for example:

```
Accounts / Northwind
  last-call-notes.docx
  northwind-10K-FY25.pdf
  account-plan.docx
```

She then points Claude at that folder, which appears in Cowork's chat bar as Accounts / Northwind. Claude reads her last call notes, the saved 10-K and the internal account docs in place. When she asks for a one-page account brief, Claude writes the finished brief back to the same folder, next to the files it read.